**A warning that no local edit removes**

Every morning, Fatima, an analyst at a logistics company, sees Claude Code flag a deny rule on `Write(docs/**)`. She has searched her own configuration and the project's, and the rule is in neither.

It comes from managed settings, the configuration her organization deploys. Two signs confirm this. Running `/permissions` and selecting the rule shows `From enterprise managed settings`. In the full "is not matched by file permission checks" warning, the parentheses that name the rule's origin read `managed policy settings`.

A Claude Code user can't change such a rule or clear its warning. Fatima forwards the warning to whoever maintains the managed settings, who can replace `Write(docs/**)` with `Edit(docs/**)`. The same applies to a "matches no tool · check for typos" row: when `/permissions` reports `From enterprise managed settings`, the row goes to the maintainer.